The ip-legal plugin in anthropics/claude-for-legal maintains three things, according to the orientation Claude gives during its cold-start setup interview. The first is a practice profile holding the brand watch list, approval chain and C&D (cease-and-desist) triggers. The second is a portfolio register with renewal deadlines, and the third is a set of per-matter clearance and triage memos. The plugin writes the user's practice-area mix, jurisdiction footprint, enforcement posture and approvers into a plain-text file that every skill in the plugin reads. All answers can be changed later.